After running the deployment for a podcast-production tool's storage bucket, a developer opens a ticket titled "create access roles for Anthropic" and starts hunting for a second script.

No second script is needed. When you set up Enterprise Frontier Safeguards customer-owned storage on Amazon S3, the beta feature that keeps Sealed Safety Data in your own bucket, the setup file from the Claude Console covers the roles too. With CloudFormation, the stack deployed for the bucket and its KMS key creates all seven IAM roles. With Terraform, the apply that builds the bucket and key does the same.

If the CloudFormation command printed `Successfully created/updated stack`, or the Terraform run ended with `Apply complete!`, she can close the ticket and move on to connecting the bucket. Creating roles by hand belongs to the **Your own tooling** option.